Samuel manages vendors for a school catering business and once signed a deal without noticing that it said nothing about insurance. He wants a checklist that catches missing terms as well as odd ones.

The review-contract skill of the Legal Productivity Plugin in Anthropic's anthropics/knowledge-work-plugins repository covers at minimum 12 clause categories: limitation of liability, indemnification, IP ownership, data protection, confidentiality, representations and warranties, term and termination, governing law and dispute resolution, insurance, assignment, force majeure, and payment terms.

For each clause, the skill has Claude assess it against the organization's playbook of standard positions, or against generic standards when there is no playbook, and note whether it is present, absent or unusual. A missing insurance clause like Samuel's would be noted as absent. The analysis should be reviewed by a qualified legal professional.